**Pre-upload checks for a custom Claude skill**

The pre-upload checks are four reviews of a custom skill's files, done before its ZIP file goes to Claude:

1. Read `SKILL.md`, the skill's instruction file, for clarity.
2. Verify that the description accurately reflects when Claude should use the skill.
3. Confirm that every file the skill references exists.
4. Validate the frontmatter, the YAML block at the top of `SKILL.md` that holds the `name` and `description` fields.